Work that depends on someone remembering it tends to slip, according to Anthropic, which gives two examples: the weekly update that gets skipped and the urgent email that gets missed. The company's answer is to have Claude run such recurring work on a schedule, so that it is handled while the user is away. Both the claim and the remedy appear in Anthropic's description of "Scheduled tasks: hand Claude the work you repeat every week", its webinar with partner Andela.